**Minimum advisor calls on multi-step tasks**

Anthropic's timing block for the beta advisor tool (`advisor_20260301`) on the Claude API sets a floor for tasks longer than a few steps: the executor model calls the stronger advisor model at least once before committing to an approach and once before declaring done. Short reactive tasks are exempt from repeated calls. When the tool output just read dictates the next action, the executor need not keep consulting, because most of the advisor's value arrives on the first call, before the approach crystallizes.